Whether a company has yet to provision Claude Enterprise, is partway through a pilot, or is rebuilding its deployment, somebody has to set Claude up and stay responsible for it afterward. That person may be heading the rollout or helping with it. Claude Academy addresses this audience with the course "Deploying Claude Enterprise with Confidence."